**Client intake notes for a consultancy that builds Claude spend reports**

A consultancy sorts each new client by the Claude product it uses before promising any report. These notes cover four clients and the legacy Usage and Cost API, a pair of Admin API endpoints that return an organization's historical usage and cost.

**Client A: Claude Enterprise (claude.ai).** The legacy Usage and Cost API is closed to this client. It needs an Analytics API key, which opens two options: the Usage and Cost Analytics API, in beta, and the cost and usage endpoints of the Claude Enterprise Analytics API, which are legacy.

**Client B: claude.ai Team plan.** The Admin API is not offered to organizations on this plan, and the Usage and Cost API is part of the Admin API, so it is out of reach. One question is worth asking: does the company also have a Claude Console organization? If so, the Admin API can be used with that organization.

**Client C: a freelancer with an individual Claude Console account.** Such an account has no way to create an Admin API key. The freelancer first sets up an organization at `platform.claude.com/settings/organization`, the Organization settings page in the Console.

**Client D: workloads on two clouds.** For Claude Platform on AWS, the report should be built on the Usage and Cost Analytics API instead of the legacy one. For Claude Models on Google Cloud (Anthropic managed), the legacy API offers its usage endpoint only. Cost figures for that platform come from the Usage and Cost Analytics API or from the **Cost** page in the Claude Console.